**Q: I've already wired up Zoom's meeting metrics. I'm guessing webinars use a completely different layout and I'll have to learn it from scratch?**

No, the layout is the same. In the Dashboards tag of the Zoom Accounts API, as listed in the Accounts reference of the Zoom plugin for Claude, the webinar endpoints follow the structure of the meeting endpoints:

```
GET /metrics/webinars
GET /metrics/webinars/{webinarId}
GET /metrics/webinars/{webinarId}/participants
GET /metrics/webinars/{webinarId}/participants/qos
GET /metrics/webinars/{webinarId}/participants/{participantId}/qos
GET /metrics/webinars/{webinarId}/participants/satisfaction
GET /metrics/webinars/{webinarId}/participants/sharing
```

These list webinars, get webinar details, get participants, list participant QoS, get one participant's QoS, get post-webinar feedback and get sharing/recording details. The feedback operation is `participantWebinarFeedback`, whereas the meeting equivalent is `participantFeedback`.